**Readiness gates and bridge constants in the Zoom plugin's stability strategy**

The stability strategy in the virtual-agent skill of the partner-built Zoom plugin (anthropics/knowledge-work-plugins) makes two recommendations about the structure of Zoom Virtual Agent integration code. First, SDK calls should be wrapped behind readiness gates, meaning checks that hold a call until the SDK is ready. Second, bridge constants should be centralized, so that a renamed command or event stays isolated to the one place where those constants are defined.